A quiet end of stream is easy to mistake for finished work in Claude Managed Agents. No exception is raised, the loop exits, and the turn may still be unfinished. Outright failures interrupt the stream as well. In both cases a TypeScript client should treat the turn as open, since only a status event that it has actually read marks the end. Until that status arrives, the client reconnects to the session's event stream, the one opened by `client.beta.sessions.events.stream(session.id)` in the SDK's beta namespace.